Tomás set up a public GitHub repository of plugins for his nonprofit's volunteers and configured them to install by themselves. Days later, nothing has installed, and volunteers still have to add each plugin by hand. His entry in Claude Desktop on 3P lacks a pin, the setting that fixes which marketplace version devices get.

Two kinds of plugin marketplace require a pin for automatic installation: a `url` marketplace on a public host, and a git repository on a public host such as `github.com` when the repository is public or the entry has no credential. Unpinned, they behave as `"available"`, so users install what they want. Four of Anthropic's marketplaces are exempt when the entry has no `ref`.

Tomás sets `ref` to a full commit SHA:

```json
{
  "source": "github",
  "repo": "riverside-aid/claude-plugins",
  "ref": "a1b2c3d4e5f6a7b8c9d0e1f2a3b4c5d6e7f8a9b0",
  "installationPreference": "auto_install"
}
```

A `url` entry needs `manifestSha256` instead.